**Q: My understanding is that Claude only looks at Expensify during the close and doesn't change anything there. Correct?**

That is correct. In the month-end-prep skill of Anthropic's Small Business plugin, Expensify is read-only search. It reports expenses, reports, receipts and approval states, and it changes nothing. The skill singles out Expensify's has-receipt filter, which surfaces the substantiation gap, meaning expenses that have no receipt attached. That gap becomes a line in the close packet. The skill's example is "USD 2,140 across 17 expenses with no receipt attached", which it describes as a close-packet line an accountant will actually use.